In a debate-practice app, the developer tags every student argument for reuse and never removes a tag. After a few rounds, all four available slots are taken, and the developer fears that untagging old arguments will throw them away.

Incremental prompt caching in the Claude Messages API doesn't need the old tags. On each turn, put `"cache_control": {"type": "ephemeral"}`, an explicit cache breakpoint, on only the last block of the last message, and drop it from earlier turns. Blocks that were marked on a previous turn are still read from the cache, and that read refreshes their lifetime. The condition is timing: the next request has to arrive within 5 minutes.

When building each request, the app should strip the marker from the previous student argument and add it to the newest one. A separate marker on the system message can stay in place.